Review targets in Anthropic's Cyber Verification Program (CVP) depend on the application. Defense Access has a target of two days. Red Team Access has a target of two weeks, though these reviews are currently taking longer because of high demand. A managed service or constrained product, the two external use types open to applications, takes about one week. Specialized Access has no set target. It takes longer than Red Team Access because Anthropic reviews every organization in depth in collaboration with the US government.